A request for a TRES Finance ledger link, dashboard link or filter link is supposed to be handled in one place rather than by composing a URL by hand. The intended use is an ad-hoc filtered view that the user spells out in ordinary English, such as last month's Ethereum spam transactions. Claude receives both the scope and the ban on hand-crafted URLs from tres-ledger-link, a skill in the TRES Finance plugin for Claude Code.